**Deleted sessions used as an accidental archive**

A patent-illustration studio deletes each session when a drawing job ends. Staff noticed that the working folders stayed on the cluster, and they now dig old sketches out of them when a client calls back.

That habit is unsafe once the studio upgrades. When self-hosted Claude Managed Agents on Kubernetes is upgraded from 0.16.0 or earlier, the upgrade can permanently delete the `/workspace` volumes of two kinds of session: those that were deleted, and those that were lost in a restore.

The copying has to happen while the old release is still running. Before the maintenance window, the studio should go through the `/workspace` volumes of such sessions and copy every file worth keeping to storage of its own. Waiting until 0.20.0 is up may be too late, since the deletion is permanent.